Devon builds a note-taking bot for a sales team and needs it to enter a call, check whether it is still inside, and exit afterward. The Zoom Video SDK for Linux puts four session management methods on its main interface, `IZoomVideoSDK`. `joinSession(ZoomVideoSDKSessionContext& params)` joins and returns an `IZoomVideoSDKSession*`, the session information interface. `getSessionInfo()` returns that same pointer type, so Devon can fetch the session later. `isInSession()` answers with a bool. `leaveSession(bool end)` leaves and returns `ZoomVideoSDKErrors`. The signatures are listed in the Linux API reference of the partner-built Zoom plugin for Claude.

```cpp
void attend(IZoomVideoSDK* sdk, ZoomVideoSDKSessionContext& ctx, bool end) {
    IZoomVideoSDKSession* joined = sdk->joinSession(ctx);
    if (sdk->isInSession()) {
        IZoomVideoSDKSession* info = sdk->getSessionInfo();
        ZoomVideoSDKErrors result = sdk->leaveSession(end);
    }
}
```